**Starting and stopping the stopwatch on a Claude application**

Any latency figure for software built on the Claude API depends on when the timer stops. The `/claude-api latency-optimize` workflow offers two stopping points.

*Time to last token (TTLT)* runs until the full task is finished. It covers every model call and every tool run. If an agent calls Claude three times and waits on a database lookup and a web fetch in between, the lookup and the fetch are part of its TTLT.

*Time to first output (TTFT)*, also called time to first visible output, runs until the first text or tool call appears, after any thinking. It is the better measure when a person watches the output stream. An application that does not stream shows nothing early, so its first-output timing means little until streaming is added.

Voice narrows the definition. A tool call normally stops the TTFT timer, but a tool call is not speech, so for a voice turn the timer keeps running until the first text arrives.

When nobody has stated a preference, the kind of application suggests the wait that usually matters:

| Application | Wait to time |
|---|---|
| Chat or agent whose user wants the finished result | The whole task |
| Chat that streams, or a voice turn | Time to first visible output (first text for voice) |
| Machine caller with a deadline | The whole call at a high percentile, compared with the deadline |
| Job with a finish time | Wall-clock time of the whole job at production's concurrency |

These are defaults, and the workflow states them as assumptions.